Amara runs a small online bookshop and has an agent rebuilding her checkout pages. An hour in, she decides the shipping form matters more than the coupon field. She wants to pass along that change of priority as a one-time note.

The Claude Code config in Anthropic's repository anthropics/cwc-long-running-agents provides a hook for steering of this kind. The script `.claude/hooks/steer.sh` surfaces the content of `./STEER.md` to the agent once and then clears it.

Amara writes her instruction, that the shipping form should come first, into `STEER.md` in the project directory. The hook shows that text to the agent a single time. Since the content is cleared afterward, the same note is not delivered again, and she writes fresh text into `STEER.md` whenever she has another direction to give.